**Backends catch up with `AwsBackend` in the Java SDK**

Two backends in the Anthropic Java SDK, `AwsBackend` and `BedrockMantleBackend`, already wrapped their API key in an `Optional<String>`. Version 3 extends that style to getters that could return `null` in v2. These are `awsCredentialsProvider()` and `apiKey()` on `BedrockBackend`, `resource()` on `FoundryBackend` (its v2 name was `getResource()`), and `authToken()` and `apiKey()` on `AnthropicBackend`.

```java
// Before
String apiKey = backend.apiKey();
if (apiKey != null) {}

// After
Optional<String> apiKey = backend.apiKey();
if (apiKey.isPresent()) {}
```